You keep the CA already registered in the Claude Console when renewing a server certificate by hand. For MCP tunnels on Claude Platform (research preview) running on Docker Compose without programmatic access, that existing CA signs a new 90-day certificate. Export `TUNNEL_DOMAIN` beforehand if the shell is fresh, as both the first line and the `-subj` value below show.

```bash
export TUNNEL_DOMAIN=YOUR_TUNNEL_DOMAIN_HERE
openssl req -new -key data/tls.key -out /tmp/server.csr \
  -subj "/CN=${TUNNEL_DOMAIN}"
openssl x509 -req -in /tmp/server.csr \
  -CA data/ca.crt -CAkey data/ca.key -CAcreateserial \
  -out data/tls.crt -days 90 \
  -extfile data/tls.ext
```

The certificate that gets replaced is `data/tls.crt`.